Someone new to Anthropic's platform may hear agents, environments, vaults and sessions mentioned together and wonder which product they belong to. Those four pieces form the high-level architecture of Claude Managed Agents, where they are meant to fit together as one system. To see how they relate, look on platform.claude.com below the address `https://platform.claude.com/docs/en/managed-agents/`.